**Filtering total rows in report-builder**

The report-builder skill in Anthropic's small-business plugin gives Claude a fix for the double-counted parent customers in the QuickBooks sales-by-customer summary. Before ranking, summing or computing concentration, Claude drops any row whose metadata type marks it as a total. The parent summary row stays, because it is the real one. The skill states the stakes directly: "Concentration built on unfiltered rows is wrong every time, not occasionally."